**Do I need a live MCP server to test that users are blocked from adding their own?**

No. With `managed-mcp.json` in effect, Claude Code's policy check turns the command down before contacting anything, so a placeholder URL works. That file is the one administrators deploy to take exclusive control of MCP servers. On a managed machine, run:

```bash
claude mcp add --transport http test https://example.com/mcp
```

A working deployment makes the command fail with:

```text
Cannot add MCP server: enterprise MCP configuration is active and has exclusive control over MCP servers
```

Here the error is the result you want. Pair it with `claude mcp list`, which should show only the file's servers and any provided through `managedMcpServers`.